**The `aws_review` mode on Amazon Bedrock**

`aws_review` is the Amazon Bedrock data retention mode to turn on when you want Claude Code to use Claude Opus 5.6 with data retention. It has to be turned on in each AWS Region that you use. While it is on, AWS can review your prompts and responses. AWS GovCloud (US) is an exception: separate guidance covers who can use Opus 5.6 there, and that guidance applies in place of this step.